**Q: I assumed that if text can't be cited, Claude just ignores it. Does a warning in a document's `context` field change anything?**

It does. In the Claude API's citations feature, `context` is a string on a document block that Claude can use but cannot cite. The Claude Cookbook citations notebook, which uses `claude-sonnet-5-5`, shows the effect with a PetWorld loyalty program article whose `context` warned that it had not been updated in 12 months.

Claude ended its answer by noting that some details may have changed and that the current terms were best verified with PetWorld directly. That closing text block carried no citations. Every citation in the response quoted only the article text from the document's `data` field, and none quoted the warning.